Where a system prompt for Claude belongs depends on which Anthropic API receives the request. A request with its own `system` parameter for that purpose is a Messages API request. When the system prompt is written as plain text ahead of the first `\n\nHuman:` turn in the prompt, the request is for the Text Completions API. Both placements were stated in evaluation answers recorded in the Claude Cookbook guide "Retrieval augmented generation", dated July 2, 2024.